Research sessions for a podcast producer's assistant run on Claude Fable 5.2, and the team wants a different model to write the summaries of older discussion while recent turns stay intact.

The Claude API's two server-side compaction kinds differ here. Threshold compaction always writes its summary with the model named in the request, which here is Fable 5.2. An on-demand compaction request (beta `compact-2026-09-04`; confirm model and platform availability) can name another supported model.

The choice of that model has a consequence. Fable 5.2 has preserved thinking, where `thinking` blocks are verified against their conversation. The thinking in kept turns stays valid only if every compaction request since it was produced ran on a model with preserved thinking. That group is Claude Fable 5.2, Mythos 5.2, Fable 5.1, Mythos 5.1, Opus 5.5+, Sonnet 5.5+ and Haiku 5.5. One compaction on any other model breaks the condition.